Syncing crypto bookkeeping to Bexio or QuickBooks Online from Claude relies on platform-specific tools in the Breezing connector, which exposes the Public API of Breezing's crypto accounting software. Each platform has a sync tool, `bexio_sync` and `qbo_sync`, and an accounts refresh tool, `bexio_accounts_refresh` and `qbo_accounts_refresh`. QuickBooks Online has three more in the connector's tool list: `qbo_accounts_create`, `qbo_classes_refresh` and `qbo_entities_refresh`.